A multiple of 9.688 is shown as 9.7x and revenue of 18.47 as $18.5m, both at one decimal. A market size of 18.47, being $10bn or more, becomes $18bn, while sizes under $10bn use the nearest $0.5bn or $0.1bn. A 16.4% compound annual growth rate becomes 16% or 16.5%, and a 27.7% market share becomes 25% or 30% unless it matches its source. Size ranges keep their sources' precision. These are typical conventions, adjustable for magnitude and template style, from the pitch-deck skill's `calculation-standards.md` in the Pitch Agent plugin of anthropics/financial-services.